**A user lets an MCP client reach a server on their behalf**

The most common authorization situation in the Model Context Protocol (MCP) has a person present who gives permission interactively, so that an MCP client may access a server for them. This case is part of MCP itself. The mechanism that covers it is the OAuth 2.0-based authorization framework included in the core MCP specification.